Four volunteers share a Ruby codebase for a neighborhood food bank, and each indents differently. Their coordinator, Lucia, wants consistent code without tidying by hand, and sometimes she wants to fix only the few lines she touched.

Formatting support in the Ruby LSP plugin for Claude Code keeps code consistent in two ways: on save, or on demand when someone asks for it. It includes range formatting, which applies to a chosen span of lines and so suits Lucia's small edits. It also includes on-type completion of `end` tokens, meaning the keyword that closes a Ruby block is completed during typing. The plugin brings Shopify's open-source Ruby LSP implementation into Claude Code, and it calls for Ruby 3.0+ to be available in the environment.